Once the replacement install passes its tool call test during a certificate option change on a Claude Enterprise MCP tunnel, you can restore what you took out earlier. Two earlier steps may have cost you hosts: keeping the total at three pods and hosts or fewer, and removing the first install early. Add those hosts again, with the replacement (the second install) serving as the first host for each.